**A modular setup interview for corporate counsel**

The corporate-legal plugin in Anthropic's claude-for-legal GitHub repository is set up through a skill named cold-start-interview, which a user runs with this command:

```
/corporate-legal:cold-start-interview
```

The interview is modular. It first works out which of four practice areas apply to the user: M&A, Board & Secretary, Public Company and Entity Management. Each active area, called a module, gets its own targeted questions, and only the relevant sections are written to the plugin's config.

The skill gives its reason for this design: corporate counsel roles "vary more than almost any other in-house function." Its contrast is between a solo general counsel (GC) at a 50-person startup, who runs M&A, manages the cap table and serves as secretary to the board, and a corporate counsel at a Fortune 500 company, who might own only §16 filings and the disclosure committee process.

The order of work is fixed. Part 0, which covers the user's role and integrations, comes first, and the modules follow. Two seed documents feed the setup: a diligence request list and one prior issues memo. The skill then has Claude extract categories, thresholds, memo format and AI tool config.

The result is a practice profile. Claude is told to use the template at `${CLAUDE_PLUGIN_ROOT}/CLAUDE.md` as the scaffold for its sections and to save the completed profile here, creating parent directories as needed:

```
~/.claude/plugins/config/claude-for-legal/corporate-legal/CLAUDE.md
```

A run with the `--new-deal` flag writes deal-specific context to a different file, `~/.claude/plugins/config/claude-for-legal/corporate-legal/deals/[code]/deal-context.md`.